Between lectures, a university instructor wants to try a research chatbot, but she has no wish to register an app with a messaging company or expose her laptop to the internet. The Chat SDK × Claude Managed Agents quickstart (`managed-agents/chat-sdk` in the anthropics/claude-quickstarts repository) asks for none of that.

Its README describes Vercel's Chat SDK as a universal chat layer: one type-safe handler and 15+ adapters, from Slack and Teams to Discord and WhatsApp. An adapter connects the handler to one chat surface. The quickstart uses the web adapter, so there is no chat platform to register with. She creates no Slack or WhatsApp app, verifies no webhook and runs no tunnel. The only credential is Anthropic auth, meaning an API key or a single run of `ant auth login`.